Someone on a parcel-tracking team misplaced a webhook's signing secret and tries to look it up with a role holding `AnthropicReadOnlyAccess` on Claude Platform on AWS. The webhook itself is readable, but its secret is not.

The `Get*` and `List*` wildcards in that managed IAM policy, also present in `AnthropicInferenceAccess` and `AnthropicLimitedAccess`, reach many settings and records: each agent, environment, vault and webhook, every user profile in the account, registered encryption key ARNs and metadata, the organization's telemetry destinations, its usage and cost data, and its Activity Feed if the Compliance API is on.

Four things are never exposed through them: vault credential secrets, webhook signing secrets, encryption key material and telemetry destination header values. Regenerating the secret uses `POST /v1/webhooks/{id}/regenerate_signing_secret`, which requires the `RotateWebhookSecret` action. Neither wildcard matches that action.